**Q: When an agent on self-hosted Claude Managed Agents goes online, which part of the stack does the work? I assumed my own server made the requests.**

Your inference provider does it. Self-hosted Claude Managed Agents offers two web tools: `web_search` runs web searches, and `web_fetch` reads pages. Both operate through the inference provider that your server uses, and neither is active until you, as the operator, enable them.

Know where the data goes before you switch them on. A search query can contain text from the session, and that text reaches the search service your provider uses. A fetched URL can likewise carry session text to the site that the agent reads.